**The `slws_` ID in Claude Tag Terraform configuration**

The `slws_` ID identifies a Slack workspace in Claude Tag, and it is the value that the `id` of an `anthropic_beta_claude_tag_slack_workspace` resource takes. A data source of the same name finds it from Slack's own workspace ID through `find_one_by`. Both rely on the Claude Tag API, in beta for Claude Enterprise organizations only.

```hcl
data "anthropic_beta_claude_tag_slack_workspace" "main" {
  find_one_by = {
    slack_workspace_id = "T01ABCD2EFG"
  }
}

resource "anthropic_beta_claude_tag_slack_workspace" "main" {
  id = data.anthropic_beta_claude_tag_slack_workspace.main.id

  settings = {
    enabled = true
  }
}
```